**Q: If a Zoom webhook event reaches my handler twice, I figure I can drop the repeat by checking `event_id`, or by combining a few fields into one key. Is that the approach the Zoom plugin recommends?**

That matches it. Idempotency, the property that handling the same event twice has no extra effect, is one of the failure-handling minimums in the Zoom plugin's guide "Automatic Skill Chaining: REST API + Webhooks." The guide offers two ways to deduplicate. One is to key on `event_id`. The other is a composite key made of three fields: (`event`, `event_ts`, `meeting_uuid`). Deduplication matters for logic like this line from the guide's Node.js example, which would count a participant twice if a duplicate were processed:

```js
if (evt === 'meeting.participant_joined') state.participants += 1;
```